**I run an ML team, and our production fixes drag on. How long did fixes take at Delight.ai, and what made them faster?**

Delight.ai, which builds AI customer support agents, reported that fixing, testing, and redeploying a production agent used to take about a week. After adopting Claude Code, it takes one or two days at most. The errors in question are ones like wrong pricing or incorrect legal language, which demand an immediate fix.

Clara Park, a software engineer on Sendbird's AI/ML team, said most of that week was manual work. Each AI engineer kept a separate Python notebook for generating test conversations and labeling them, which she called inefficient. The time dropped once the team integrated everything into one tool that all the engineers use. Now, she said, they can directly fix a production conversation that shows issues.